During a bug review for an apartment-hunting assistant, two teammates talk past each other. One says that "the trace for the rent lookup" failed, and the other cannot tell whether she means the renter's entire request or just the lookup.

OpenTelemetry tracing for Claude has a separate word for each. A *trace* is the full record of one request as it moves through a system. A *span* is a single step within a trace, for example a model request or a tool use. In their case, the renter's request from start to finish is the trace, while the request to the model and the rent lookup tool use are spans inside it. Spans can come from the Anthropic SDK, from the Claude API, or from both, and with both set up they share one trace per request.